On a film set, the line producer signs off a prop purchase proposed by a Claude agent. The production app restarts, reloads the paused session and shows the same purchase as awaiting approval. The developer concludes that the first approval was lost.

It may well have gone through. In Claude Managed Agents, a custom tool call (one that your application runs) whose `evaluated_permission` is `ask` still shows `ask` after you approve it. The value alone can't tell a reconnecting client whether a decision was made. The app has to search the session's events for its own `user.tool_confirmation` on that call. If one exists, it sends only the `user.custom_tool_result`, with no second prompt and no second confirmation.

When reading history through `events.list()`, count a confirmation only if it has a `processed_at`. Skip the call altogether if its thread has terminated or shows a result that the app didn't send.